A platform engineer, Sofia, pipes JSON responses from many admin calls into one log. To pick out the records of people joining groups, she has been guessing from which keys happen to be present, and the guesswork is fragile.

The Claude API gives her a fixed marker. When Add RBAC Group Member (`POST /v1/organizations/rbac_groups/{rbac_group_id}/members`) adds a User to an RBAC Group, it returns an `RBACGroupMember` object whose `type` field names the object type. For RBAC Group Members that value is always `"rbac_group_member"`:

```json
"type": "rbac_group_member"
```

Sofia can replace her key-sniffing with a single equality test on `type`. The endpoint is part of the RBAC Groups API, offered to Claude Enterprise organizations only, and it cannot modify groups provisioned by an identity provider (source type `"scim"`).